# Code review: continuing a mixed tool turn in Python

This change handles a Claude API response in which Claude directly called the server tool `web_fetch` (run by Anthropic) together with a client tool (run by our code). The variables `client`, `tools`, `messages` and `response` come from the first `client.messages.create` call, and `output` is the client tool's output.

```python
tool_results = [
    {"type": "tool_result", "tool_use_id": block.id, "content": output}
    for block in response.content
    if block.type == "tool_use"
]
follow_up = tool_results + [{"type": "text", "text": "Keep it short."}]
```

**Blocking: drop the text block.** The follow-up user message may hold `tool_result` blocks and nothing more. Trailing text signals that the assistant turn is finished while the fetch is still unresolved, and the API returns a 400 `invalid_request_error` saying the `web_fetch` tool use "was found without a corresponding `web_fetch_tool_result` block".

**Moving the text first fails too.** Content before the results triggers an earlier error: "`tool_use` ids were found without `tool_result` blocks immediately after". Skipping a client ID, or sending no results, produces that same error. Send "Keep it short." as its own user message once the turn has completed.

**Suggested continuation:**

```python
if response.stop_reason == "tool_use" and tool_results:
    continuation = client.messages.create(
        model="claude-opus-5-6",
        max_tokens=4096,
        tools=tools,
        messages=[
            *messages,
            {"role": "assistant", "content": response.content},
            {"role": "user", "content": tool_results},
        ],
    )
    messages += [
        {"role": "assistant", "content": response.content},
        {"role": "user", "content": tool_results},
        {"role": "assistant", "content": continuation.content},
    ]
```

The list comprehension can stay, since it answers only client `tool_use` blocks. The `tools` array is unchanged from the first call. The final lines record the first response, the results and the second response in that order, which later requests need.